**Is it fine to drop a run from my tracker as soon as `workflow_run.error` shows up? I assumed an error event is terminal.**

Keep tracking it. For dynamic workflow runs in a Claude Managed Agents multiagent session (beta), the final status event is always `workflow_run.status_ended`. A run that ends with `result.type: "error"` sends two events in order:

1. `workflow_run.error`, carrying the error
2. `workflow_run.status_ended`, with the same error under `result.error`

Remove the run only when the second event arrives with its `workflow_run_id`. If you drop it at the first one, the ending event refers to a run you no longer hold. Since both events report the same error, count or alert on the failure once instead of twice.